**Q: I'm new to this. Claude Code lists an LSP tool, but Claude never seems to use it. What am I missing?**

The LSP tool, which gives Claude code intelligence from a language server, is inactive until you install a code intelligence plugin for your language. Two pieces are needed. The plugin supplies the language server's configuration to Claude Code, and you install the server binary yourself, so adding the plugin alone isn't enough.

Also check where you're working. In cloud sessions, Claude Code doesn't start plugin language servers, and the LSP tool stays inactive there even if you have the plugin.